Scheduled tasks and projects are two Claude Cowork features for running and organizing delegated work. A scheduled task runs either on demand or automatically on a cadence the user chooses. A project groups related tasks into a workspace that has its own files, context, and memory. Claude Cowork is Anthropic's product for multi-step knowledge work that Claude carries out on a user's behalf, and it is available on paid Claude plans.